**A summary without a verdict**

The director of a small theatre wants her trustees to discuss a candidate for general manager with the evidence laid out, and with no conclusion handed to them beforehand. In Claude Cowork, pointed at a folder containing the scorecards, rubric and interview plan, she can use this prompt:

```
Synthesize the interviewer scorecards into the debrief brief: where the panel converged, where they split, which signals are strong versus anecdotal, which competencies weren't covered, and the three questions to resolve in the debrief. Do not recommend hire or no-hire; that decision belongs to the panel.
```

It asks for five things: convergence, splits, signal strength, uncovered competencies and three open questions. The last sentence states what not to do. It is there because Claude does not make hiring decisions; the debrief brief organizes the evidence so that the people in the room can decide.